For Priority Tier only, Claude API responses define a separate ceiling, balance and replenishment time for tokens. The ceiling is the maximum within any rate limit period, the balance is rounded to the nearest thousand, and the time is an RFC 3339 timestamp. On the input side these values sit in `anthropic-priority-input-tokens-limit`, `anthropic-priority-input-tokens-remaining` and `anthropic-priority-input-tokens-reset`. The output side uses `anthropic-priority-output-tokens-limit`, `anthropic-priority-output-tokens-remaining` and `anthropic-priority-output-tokens-reset`.